To tell a Claude Managed Agents deployment in Terraform which agent it runs, the agent's ID goes two levels deep. An outer object wraps an inner object, both carry the name `agent`, and neither may be left out. The String `id` and the Number `version` sit in the inner one, so their paths are `agent.agent.id` and `agent.agent.version`. This doubled shape is the schema of the `agent` argument on the Anthropic Terraform provider's `anthropic_beta_deployment` resource.

```terraform
agent = { agent = { id = "..." } }
```